**The Add connector dialog in claude.ai asks me for a type and shows a tunnel OAuth option. I'm an Owner adding a tunneled MCP server. What do I pick?**

For the standard flow on a Claude Enterprise MCP tunnel, select **Web** and leave **Tunnel OAuth configuration** off. Start at **Organization settings > Connectors**, click **Add** or **Add connector**, and select the custom connector option. Enter the URL, check or enter the name, choose the authentication settings, and click **Add**.

Beforehand, get the connector URL, the authentication settings to choose, and any OAuth client ID. Afterward, a tool call through the tunnel confirms that the route works. If the OAuth authorization server is internal or its source-IP allowlist blocks Anthropic, different steps can apply, depending on its route and split metadata.